**Q: How do I kick off a code review eval in Claude Code, and will I have to rebuild everything next week when I want to run it again?**

Open Claude Code in your terminal at the root of your repository, then run this at the prompt:

```text
/eval-builder
```

From there, Claude guides you through building a test set of past pull requests, running an eval of `/code-review` on them, growing the set, and tuning `REVIEW.md`.

You won't need to start over next week. When you run `/eval-builder` again, Claude reuses the test set that you saved. The command is in public beta and needs a Claude subscription and Claude Code v2.1.346 or later.